An account manager asks whether the full defect report and investigation can be pulled out of the quality register, and whether the register page could be forwarded to a buyer. In the claude-for-manufacturing plugin, neither fits the design.

A row under the quality register record contract carries references, never documents. It holds the reference of the nonconformance report (NCR) and a one-line summary of the condition found:

```yaml
ncr_ref: NCR-2026-0141
summary: "True position 0.0061 in against 0.002 in max; heat H-4140-2291 ran on three work orders."
```

The NCR itself, the 8D investigation and anything from a redacted customer pack never go into the row. The row does contain customer names and notification deadlines, and for that reason the register is internal.